**Cancelling a prompt stuck behind a startup hook**

When a Claude Code prompt sat waiting for a SessionStart hook to finish, pressing Esc cancelled it, starting with version 2.1.271 on September 14, 2026. Users could also see when a hook was running and for how long. That status covered four hook types, SessionStart, UserPromptSubmit, PreToolUse and SessionEnd, and it appeared with elapsed time in the spinner.